Putting everything an agent should remember into one long file runs into a ceiling in Claude Managed Agents: a single document tops out at 100 kB, approximately 25k tokens. The recommended structure goes the other way, with many small, focused files, for instance one for formatting standards and another for a user's preferences. Up to 10,000 such documents, known as memories, can exist in the same collection. Both caps belong to memory stores, the beta feature that carries information from session to session.